A company that sells a Claude-based scheduling product holds a Business Associate Agreement (BAA) with Anthropic, and it also has Legacy Zero Data Retention (ZDR). A developer wants the quickest way to put staff prompts under added safeguards and plans to state that the existing organization contains no protected health information (PHI).

That shortcut is the one to avoid with Enterprise Frontier Safeguards (EFS), a beta feature on Claude Platform. A company with both a BAA and Legacy ZDR should use EFS in a new organization. It should not confirm that its current organization is free of PHI.

The rule covers both ways of confirming: the Verification Portal at portal.anthropic.com and the Anthropic account team. The developer therefore makes no PHI confirmation for the current organization through either channel and plans EFS for a new organization.